**Q: Our team trains its own models. Is there anything we can do at training time against malicious prompts and harmful responses, or is it all filtering after the fact?**

There is a training-time option. Anthropic's "Zero Trust for AI agents" guide says that if you are developing your own models, mitigation techniques like constitutional classifiers can also be applied during training. The result is specifically trained LLM guards, meaning language models trained to act as monitors, that watch both input and output. The condition is worth keeping in mind: this advice is addressed to organizations that develop their own models. Constitutional classifiers also appear in the guide's Advanced tier for input sanitization, which calls for AI-based classifiers trained on adversarial examples as one of several detection methods run in sequence.